**Briefing: Shoptet Sales & CRO Skills - Automations.app**

Shoptet Sales & CRO Skills - Automations.app is a plugin in the Claude marketplace, listed at https://claude.com/marketplace/plugins/shoptet-sales-cro-skills-automations-app. It bundles ten skills for Shoptet, and its listing describes them by the areas of work they address.

The areas appear in the listing in this order:

- storefront audits
- product variants
- checkout and shipping
- coupon profitability
- opt-in capture
- lifecycle email
- Multishop
- shopping feeds
- conversion testing

Several of these concern the storefront and what it sells: audits of the storefront, product variants and shopping feeds. Others deal with the purchase itself, namely checkout and shipping and the profitability of coupons. Opt-in capture and lifecycle email concern signups and the email sent to customers. Multishop and conversion testing complete the set.

One other product is named in the description, an add-on from Poptin. The listing's wording is: "Poptin’s add-on is optional for relevant signup workflows." Two points are contained in that sentence. The add-on is associated with signup workflows where it is relevant, and for those workflows it is described as optional rather than required.